**Q: My siege run in the math-proof plugin proved its target early, with plenty of rounds left. Can it go after something bigger?**

It can, under conditions. `/math-proof:siege` lets the judge raise the goal once the current one is PROVED and a more significant result, either a stronger statement or the general case of what was proved, looks within reach of the rounds that remain. The raise is always entered in the claims ledger as an OPEN `[GOAL]` line with the locator `roundN_plan`, N being the current round's number. The judge must never write a PROVED `[GOAL]` line claiming more than the result files actually prove. One exception removes the option: when your problem posed the claim and it is proved as posed, there is nothing to raise to, so the judge concludes.